**Turning a URL into a host for a Claude Tag domain entry**

Pasting `https://api.example.com:443/v2` as a host won't do, since scheme, port and path aren't permitted there. Write `api.example.com` to match exactly that host, or `*.example.com` to match it together with deeper names like `a.b.example.com`, though not the bare `example.com`.

```json
{"hosts": ["api.example.com"]}
```

Matching all hosts takes `*`, which is valid only as the sole host of an allow entry. These values go in the `hosts` list of a domain entry, a Bundle's allow or block rule in the Enterprise-only, beta Claude Tag API.